A DevOps engineer wants a quick test of whether Claude Desktop will still reach her company's HTTPS Git server once Claude's commands in chats and tasks stop accepting older encryption. Staff reach that server through a proxy.

For Claude for Government and Claude Desktop on third-party (3P), the check runs from the users' network in a Bash terminal with OpenSSL version 3 or later:

```bash
openssl s_client -connect git.example.com:443 \
  -cipher ECDHE+AESGCM -groups P-256:P-384:P-521 \
  </dev/null 2>&1 | grep -E 'Cipher is|sigalg'
```

She replaces `git.example.com:443` with her server's name and port. Because of the proxy, she adds it after `s_client`, as in `-proxy proxy.example.com:8080`. After each change to the server, she runs the command again. `Cipher is` followed by a cipher name, with no `sigalg` value starting with `dsa` or `DSA`, means no change is needed for January 4, 2027.